**I've handled regulator filings for years. Is the document that claude-for-legal's pia-generation skill writes the DPIA you'd send to a supervisory authority?**

It isn't. The pia-generation skill in the claude-for-legal privacy-legal plugin from Anthropic produces the internal Privacy Impact Assessment (PIA), written in the team's house format. It does not write a DPIA, the impact assessment meant for a supervisory authority, which the skill describes as "a more formal document with specific regulatory requirements." The skill regards producing an internal PIA as research and documentation, while submitting a DPIA to a supervisory authority is the consequential act. Before any such submission it has a gate: a user whose configured role is Non-lawyer is asked whether an attorney has reviewed it, and the skill says not to proceed without an explicit yes.